**What working habits does Anthropic's Claude Code Level 1 workshop actually teach?**

"Claude Code, Level 1: From Ticket to Pull Request" covers five habits, one topic at a time. Anthropic says these are the habits that make Claude Code work on any codebase:

1. Set the context first with a CLAUDE.md, which in the workshop holds your team's standards.
2. Manage your context.
3. Plan before you build.
4. Turn what you repeat into a skill.
5. Let subagents and hooks check the work.

Attendees practice them on a fintech merchant console they have never seen, while taking a real ticket to a reviewed pull request.